# Anatomy of a log command for a Helm-installed MCP tunnel

Log commands for a Claude Enterprise MCP tunnel on Helm share one skeleton. This one follows a test tool call, in which a member of your organization asks Claude to use a tool from the MCP server's connector:

```bash
kubectl -n mcp-tunnel logs -l app.kubernetes.io/component=gateway \
  -c mcp-proxy --prefix --tail=-1 --since=2m | grep "request completed"
```

| Piece | Role |
|---|---|
| `-n mcp-tunnel` | The namespace. An install with another name uses that name here and in every other step. |
| `-l app.kubernetes.io/component=gateway` | Selects the tunnel's pods. |
| `-c mcp-proxy` | Picks the proxy's log: TLS handshake failures and completed requests with your MCP server's status. |
| `--since=2m` | Limits output to two minutes, so the command must run within 2 minutes of the call. |
| `grep "request completed"` | Keeps the completed-request lines. |

In the output, the relevant line is the one whose `request_host` equals the connector's hostname.

Changing a few pieces changes the question. Tracing a failed request widens the window to 15 minutes, drops the filter, and covers the second log as well. That log, `tunnel-client`, shows whether Anthropic accepted the connect token:

```bash
kubectl -n mcp-tunnel logs -l app.kubernetes.io/component=gateway -c tunnel-client --prefix --tail=-1 --since=15m
kubectl -n mcp-tunnel logs -l app.kubernetes.io/component=gateway -c mcp-proxy --prefix --tail=-1 --since=15m
```

Between them, the two logs indicate whether the connection, the certificate, or the MCP server is at fault.

When the tunnel runs on several clusters, read the proxy log on each one and repeat the tool call until every cluster shows a new line. The exception is a procedure that names a specific install to test. For a research preview tunnel, these commands apply only on release 3.0.0 or later.